StandBy, CarPlay, and the iPad Lock Screen can show a widget that Claude made, as long as it's a small one. To change the size of such a widget, a person touches and holds it and taps the size wanted. To display a different one in its place, the same touch and hold leads to "Edit Widget." All of this belongs to custom Home Screen widgets, a Claude for iOS beta for Pro, Max, and Ultra plans.